`has_more`, `first_id`, and `last_id` make up the response envelope of the Compliance API Activity Feed, and Access Transparency events arrive inside it unchanged. These events, of type `anthropic_access`, log human access to an organization's data by Anthropic personnel. Pagination works as it does for any other activity, and so do the date-range filters `created_at.gte` and `created_at.lt`. Every `anthropic_access` activity has the standard Activity fields plus its own access-specific ones.